**Competitor analysis in Claude's Product Management plugin: which command?**

Use `/competitive-brief`. In the Product Management plugin, listed in the Claude marketplace on claude.com, that command creates competitive analysis briefs. Analyzing competitors is one of the six parts of the product management workflow that the plugin covers. The `/competitive-brief` command is separate from the plugin's other analysis commands: `/synthesize-research` turns interview notes and survey data into structured insights, and `/metrics-review` reviews product metrics. When the subject is competitors, `/competitive-brief` is the one that produces the brief.